On a government bond desk, a trader suspects that a futures contract is mispriced against the bonds that can be delivered into it. She has to find which bond matters most and check whether financing costs leave any profit.

The Bond Futures Basis workflow in the LSEG plugin for Claude covers that sequence. Its marketplace listing names four tasks. The workflow identifies the cheapest-to-deliver, the bond that costs least to deliver against the contract. It computes gross and net basis. It compares implied repo to market repo, setting the financing rate implied by prices against the rate in the market. From there it assesses basis trade opportunities. The workflow sits in the plugin's Fixed Income & Rates group, and the plugin is designed for professionals with active LSEG data entitlements.